**Q: I just installed the TRES Finance plugin for Claude Code and see something called tres-report-analyzer. What is it for?**

tres-report-analyzer is one of the skills in the TRES Finance plugin for Claude Code, which is published in the GitHub repository anthropics/claude-plugins-community. The plugin covers blockchain accounting workflows, ledger management and transaction analysis. This particular skill takes a TRES Finance report that has been exported as an XLSX file and produces an automatic findings summary, with anomalies, key metrics and action items highlighted. Its stated goal is to save users hours of manual spreadsheet review by surfacing the most important information: anomalies, failed checks, large movements and key metrics.